**Architecture decision record: tagging a ten-year support ticket archive with Claude**

**Status:** accepted for trial.

**Problem.** We must assign a product category to every archived ticket. The archive is far larger than one context window, the categories can be checked against a labeled sample, and nobody needs results the same day.

**Decision 1: split the work.** When a job exceeds a single context window, the fitting multimodel pattern on the Claude Platform is an orchestrator: divide the job and give the pieces to lower-cost models. Anthropic measured a second model in two shapes, orchestrator and advisor, and both are narrower levers than prompt caching, so caching goes on first.

**Decision 2: begin with Claude Haiku 5.5.** High volume plus checkable output makes it the first model to try. Among the newest models Anthropic measured it has the lowest cost and capability. Claude Sonnet 5.5, Claude Opus 5.5 and the frontier model, Claude Fable 5.2, rank above it in that order.

**Decision 3: use batch processing.** It takes 50% off with no loss of quality, which puts it among the "free win" levers, together with prompt caching, token hygiene and a prompt audit against the model being run. Its price is latency: it fits only work that can wait up to 24 hours, and ours can.

**Deferred: an advisor.** An advisor is a second model that the working model can consult. It is worth a trial when a lower-cost model stalls on hard decisions and nowhere else, and we have no evidence of that pattern yet. It also contributes nothing on a run where it is never consulted. If ambiguous tickets become a problem, we will first price the advisor's model working alone at low effort and measure the consult rate.